The Zoom Video SDK UI Toolkit is a pre-built video UI library for the web. According to the `ui-toolkit/web` skill in the partner-built Zoom plugin for Claude, it renders complete video conferencing experiences with minimal code. The skill contrasts it with the raw Video SDK: with the toolkit, developers have no need to build video layouts, controls or participant management, a point that the skill labels "Zero UI code".